# Which organization analytics endpoints support the product dimension?

The Claude API's organization analytics endpoints label activity with the canonical Cost & Usage product names, but each endpoint uses a different subset. Check the endpoint before building a per-product report.

**Comparing connector use across products.** Call Get Connector Usage (`GET /v1/organizations/analytics/connectors`, for Claude Enterprise organizations, with a `read:analytics` key) and send `group_by[]=product`. Only then does each row carry `product`, whose value is `chat`, `claude_code`, `cowork`, `office_agent` or `chat_cowork_unified`. The last stands for Chat and Cowork unified, meaning Cowork's features inside claude.ai chat.

**Telling Excel from Word.** The product dimension does not go that deep, since Office Agent activity shares the single value `office_agent`. Open that row's `office_metrics` object instead. Its `excel`, `outlook`, `powerpoint` and `word` entries each hold a `distinct_session_connector_used_count`, the number of distinct Office Agent sessions that used the connector.

**Comparing plugin activity.** On `/plugins`, expect just three values: `cowork`, `claude_code` and `chat_cowork_unified`. No other surface has plugin attribution.

**Comparing artifact activity.** On `/artifacts`, four values occur: `chat`, `claude_code`, `cowork` and `chat_cowork_unified`. Those are the surfaces that create artifacts, so `office_agent` never shows up.

**Looking at chat projects.** Leave the product dimension out. `/apps/chat/projects` does not support it and rejects a `product` entry in either `group_by[]` or `filter[]`.

| Endpoint | `product` values |
|---|---|
| `/connectors` | `chat`, `claude_code`, `cowork`, `office_agent`, `chat_cowork_unified` |
| `/plugins` | `cowork`, `claude_code`, `chat_cowork_unified` |
| `/artifacts` | `chat`, `claude_code`, `cowork`, `chat_cowork_unified` |
| `/apps/chat/projects` | dimension not supported |